**Need to match a Claude Platform on AWS call to its CloudTrail entry. Which value, and how do I get it from the SDK?**

Use the AWS request ID, which arrives in the `x-amzn-requestid` response header. Responses on Claude Platform on AWS have two request IDs, and this is the primary one, indexed in CloudTrail.

Because it's a response header, you read it with the SDK's raw-response accessor. The names are `with_raw_response` in Python, `.withResponse()` in TypeScript, `.withRawResponse()` in Java, `WithRawResponse` in C#, `option.WithResponseInto()` in Go, `->raw` in PHP and `.with_response()` in Rust.

The other ID, in the `request-id` header, is Anthropic's secondary ID. Keep that one for Anthropic support tickets.